EVI, Hume AI's voice-to-voice AI platform, is powered by Claude and enables five use cases listed in Anthropic's Hume AI case study:

- Practice sessions for difficult emotional interactions
- Mental health support conversations
- Customer service interactions
- AI tutoring
- Personal digital assistants

The case study presents these as examples of what the Claude-powered platform makes possible.